# Code Review: A PowerShell Setup Script for Claude Code on Microsoft Foundry

A developer submitted this script, described as "set up the Claude Code CLI on my local machine with Microsoft Entra ID sign-in":

```powershell
az login
$env:ANTHROPIC_FOUNDRY_API_KEY = "your-azure-api-key"
$env:ANTHROPIC_FOUNDRY_RESOURCE = "my-resource"
```

**Comment 1: the integration is never enabled.** Naming a resource is only part of the configuration. Claude Code also needs `CLAUDE_CODE_USE_FOUNDRY` set to `1`. The resource line itself is fine, and `ANTHROPIC_FOUNDRY_BASE_URL` with the value `https://my-resource.services.ai.azure.com/anthropic` would be a valid alternative to it.

**Comment 2: the API key line contradicts the stated goal.** Entra ID authentication calls for leaving both `ANTHROPIC_FOUNDRY_API_KEY` and `ANTHROPIC_FOUNDRY_AUTH_TOKEN` unset. Claude Code then obtains tokens through the Azure SDK default credential chain, and no API key has to be stored. Delete the line.

**Comment 3: `az login` is right for this case.** It is the sign-in to use on a local machine. The command comes from the Azure CLI, which is an optional prerequisite for Claude Code on Foundry: it is needed only when no other mechanism supplies credentials. The credential chain supports various methods for remote workloads as well as local ones.

**Comment 4: state the Azure prerequisites.** Add a note that the setup requires an Azure subscription with access to Microsoft Foundry, plus RBAC (role-based access control) permissions to create Foundry resources and deployments.

The revised script:

```powershell
az login
$env:CLAUDE_CODE_USE_FOUNDRY = "1"
$env:ANTHROPIC_FOUNDRY_RESOURCE = "my-resource"
```